`client.Files.List`, `client.Files.GetMetadata`, `client.Files.Download` and `client.Files.Delete` are the Claude API Go SDK methods for managing files in the Files API. In that order, they list files, fetch a file's metadata, download a file and delete a file. They sit beside `client.Files.Upload`, which adds files, and are called with no beta header in SDK 1.65.0 or later.